**Decision guide: Claude Haiku 5.5 or a larger Claude model?**

Prices below are base prices per million tokens (MTok), input then output. Latency is a relative ranking within the current lineup.

| Model | Price | Latency | Default effort | Reliable knowledge cutoff |
| :-- | :-- | :-- | :-- | :-- |
| Claude Haiku 5.5 | From $0.10 / $0.50 | Fastest | `medium` | Jun 2026 |
| Claude Sonnet 5.6 | $2 / $10 | Fast | `medium` | Oct 2026 |
| Claude Opus 5.6 | $4 / $20 | Moderate | `medium` | Oct 2026 |
| Claude Fable 5.2 | $8 / $40 | Moderate | `high` | Jun 2026 |

**Is the task high-volume and latency-sensitive?** Claude Haiku 5.5 is built for that profile, including routing, classification, extraction, and subagent work. It is both the quickest and the cheapest of the four. Real response time still varies with prompt length, output length, and thinking effort.

**Is capacity the concern?** Capacity does not separate these models, since all four have a 1M token context window and a 128K maximum output on the synchronous Messages API.

**Does thinking behavior matter?** Each model uses adaptive thinking, where the model chooses how much to think under the guidance of the effort parameter. In Claude Fable 5.2, Claude Opus 5.6, and Claude Sonnet 5.6 it is always on. The effort defaults in the table apply to the Claude API.

**Does the task depend on recent knowledge?** The reliable knowledge cutoff marks how far a model's knowledge is most extensive and reliable. Claude Sonnet 5.6 and Claude Opus 5.6 reach four months further than Claude Haiku 5.5 and Claude Fable 5.2. The training data cutoff of Claude Haiku 5.5 is also June 2026.